**Code review: a 128,000-token call in the Python SDK**

Submitted code:

```python
client = anthropic.Anthropic()

message = client.messages.create(
    model="claude-sonnet-5",
    max_tokens=128000,
    messages=[{"role": "user", "content": "Write a detailed analysis..."}],
)
```

**Comment 1.** This Claude API call pairs a large `max_tokens` with a non-streaming request, a combination to avoid. Some networks drop a connection that sits idle, after an interval that varies, and we would see a failure or timeout without ever receiving Anthropic's response. Streaming or the Message Batches API is worth considering for long requests, above all those past 10 minutes.

**Comment 2.** The Anthropic SDK also runs its own check on calls like this one. It validates that a non-streaming Messages API request isn't expected to go over a 10-minute timeout.

**Comment 3.** Nothing downstream needs partial output, so we can stream without writing event handlers. The SDK reads the stream to the end and hands back a whole `Message`, identical to the non-streaming result:

```python
client = anthropic.Anthropic()

with client.messages.stream(
    max_tokens=128000,
    messages=[{"role": "user", "content": "Write a detailed analysis..."}],
    model="claude-sonnet-5",
) as stream:
    message = stream.get_final_message()

print(next(block.text for block in message.content if block.type == "text"))
```

**Comment 4.** Please log `request_id` from the SDK error object whenever the API returns an error response. All Claude API responses have a unique `request-id` header, with values like `req_018EeWyXxfu5pfWkrYcMdjWG`, and error bodies echo it as `request_id`. Support can resolve a report about a specific call faster when we include it.